**Q: A colleague's compaction blocks include `tool_changes`, and mine never do. What are they doing differently?**

Their compaction request also carries the `inline-tools-2026-09-15` beta header. On the Claude API, on-demand compaction (beta `compact-2026-09-04`) writes the `tool_changes` field, a record of the net tool changes in the summarized messages, when that second header was on the request that produced the block.

Getting the field is half of it. For those tool changes to carry over, send the `compaction` block back exactly as received, with no edits, and include `inline-tools-2026-09-15` on every request that contains the block. A block that lacks the field carries no tool changes, so those must be re-declared in a `role: "system"` message.